Sorting a month of logs by spend, the developer of an appliance-repair diagnosis agent notices that a few strange faults cost far more than everything else. The model comparison done earlier used only everyday cases like clogged filters.

That comparison priced the median. On the typical task every Claude model looks similar and the cheapest looks best, but the bill is decided by the tasks the cheap model fails. The right comparison set is the hardest tenth of the workload. The tail also absorbs money when nothing fails: on one 20-problem research run, two problems carried 43% of the spend.

To redo the test, the developer pulls the hardest tenth of real cases, runs each candidate model on them through the Claude API, and compares pass rate and cost per completed task, counting failed attempts and retries.